A developer deciding how an integration should authenticate with Zoom's APIs has three methods to compare: OAuth 2.0 on behalf of a user, Server-to-Server OAuth, and the older JWT approach kept as legacy. All three are covered in one document, `authentication.md`, found under `skills/rest-api/references/` in the Zoom plugin for Claude. That plugin is the `partner-built/zoom-plugin` directory of the anthropics/knowledge-work-plugins repository on GitHub, and the document's title is Authentication Guide.